**Which status goes with which compaction error**

An HTTP 529 tied to compaction (conversation summarization) from the Claude API's beta token counting endpoint, `POST /v1/messages/count_tokens`, carries the code `compaction_unavailable`. When the status is 400 instead, a compaction-related value of `error.details.error_code` is one of `compaction_tool_changes_mismatch`, `compaction_signature_invalid`, `compaction_nothing_to_summarize`, `compaction_content_mismatch`, `compaction_block_misplaced` or `compaction_block_ambiguous`. That makes seven compaction codes in total for this endpoint, six at 400 and one at 529.